**Q: I never set anything about retries in my Anthropic SDK client. Is it retrying at all, and could that save me once we hit our monthly spend cap?**

It is retrying. The Anthropic SDKs automatically retry 429 and 5xx responses from the Claude API, using exponential backoff, which means the wait grows between attempts. With nothing configured, the default is `max_retries=2`.

That will not rescue you at the spend cap. A 429 caused by reaching the usage tier's monthly spend cap keeps coming back until access resumes, so the SDK's automatic retries fail the same way the first call did. You can recognize this 429 because it has no `retry-after` header; on the Messages API it also carries `enforced_spend_limit_reached` in `error.details.error_code`.